# Glossary for reading Claude Chartography results

The terms below appear in Anthropic's measurements of Chartography, a 100-question chart-reading benchmark that it ran on Claude Managed Agents.

**Consult rate.** The share of tasks on which the executor (the model doing the work) asks its configured advisor model for help. With Claude Fable 5.1 as advisor, a low-effort Claude Opus 5 executor asked on 88% of tasks in each run. Claude Opus 5.5 at `low` asked once in 300 tasks.

**Grader.** The model that marks answers. Claude Sonnet 4.6 replaced the benchmark's reference judge, and the models had tools. Scores can therefore be set beside one another but not beside the published leaderboard, nor beside the Claude Opus 5.5 system card, which used another grader and `max` effort.

**Pooled score.** A combination of two runs per configuration, or three for Opus 5.5. Repeated runs differed by as much as 10 points.

**Routine cost.** The price of a chart when the session's first request finds the agent's shared system prompt and tools in the prompt cache. That happens when another session of the same agent ran within the previous 5 minutes. An isolated chart adds about $0.03 USD with Opus 5 or Opus 5.5 and about $0.12 USD with Fable 5.1. Sandbox time is left out; it added less than 1% in the August 2026 runs.

**Substituted answer.** An answer supplied by Claude Opus 5 after a safety stop on Fable 5.1, seen in August 2026 under the platform's launch serving settings. When Fable 5.1 worked alone, two charts per run were answered this way after a safety refusal. When it advised, a production safety filter stopped 4 of 219 replies and Opus 5 replied instead.